# Decision guide: which Claude Code plugin install route to take

Claude Code's terminal offers several ways to install a plugin from a marketplace (a catalog of plugins). They differ in how much you already know and whether you get a review step.

**You know the plugin and want it in all your projects.** Give `/plugin install` both the plugin name and the marketplace name:

```text
/plugin install commit-commands@claude-plugins-official
```

On Claude Code v2.1.339 or later, this installs at user scope, meaning every project on this machine, and skips the confirmation step. Choosing the plugin from the command's suggestion list has the same effect.

**You know the name but want to inspect it or choose another scope.** Leave off the marketplace and ignore the suggestions:

```text
/plugin install commit-commands
```

The plugin's details pane opens, and you review it and select a scope before anything is installed. The same plugin name can exist in several marketplaces, and in that case the **Marketplace** row tells you which one the pane describes.

**You don't have a name yet.** Run `/plugin` with nothing after it. The panel starts on the **Discover** tab, which lists the plugins from your marketplaces. Type to search, then press **Enter** on a result to open its details.

**You found the plugin in a browser.** On claude.com/marketplace, click the plugin's **Claude Code** button. It copies `claude plugin install <name>@claude-plugins-official`, which you run in your shell.

The first two routes are easy to confuse. If you intend to review the plugin, submit the bare name, because selecting a suggestion installs it at user scope without asking.